The grades 6–8 band of Anthropic's `k12-lesson-plan-creation` skill (repository anthropics/k12-teacher-skills) raises the independence expected in social studies. Background knowledge arrives as assigned reading or lecture notes, which students should be able to read and annotate on their own. Sources are more complex primary materials: letters, speeches, political cartoons and data. Students are expected to do basic sourcing independently and to answer the analysis questions in writing. Vocabulary emphasizes disciplinary terms such as "corroborate," "perspective" and "contextualize."